**I'm migrating my old custom commands. For now I have both `.claude/commands/deploy.md` and `.claude/skills/deploy/SKILL.md`. Which one fires on `/deploy`?**

The skill does. When a Claude Code skill and a file in `.claude/commands/` share the same name, `/name` runs the skill, so `/deploy` uses `.claude/skills/deploy/SKILL.md`.

Markdown files in `.claude/commands/` are the older format for custom commands, which have been merged into skills. Those files keep working, so your other commands are unaffected. For `deploy`, make your edits in `SKILL.md`, because that is the file the command now runs. Skills are the preferred format for new work, since they also support supporting files such as scripts.